**Q: All my manager said was "we use Claude through Google Cloud." What should I ask her before I pick a PHP client?**

Ask who manages the offering, Google or Anthropic. The Anthropic PHP SDK has a Google Cloud client for each answer:

- Claude Models on Google Cloud (Google managed) uses `Anthropic\Vertex\Client`.
- Claude Models on Google Cloud (Anthropic managed) uses `Anthropic\GoogleCloud\Client`, which is in beta.

The class names can mislead a newcomer, since the one with "GoogleCloud" in its namespace belongs to the Anthropic managed offering and the Google managed offering sits under "Vertex". If she answers "Anthropic managed", let the team know that the client carries beta status.